A computer science student has written a script that reacts to incoming mail, and he asks where to put it and how the app will know to run it.

In Anthropic's Email Agent Demo, such a script is called a listener, and it is a TypeScript file in `agent/custom_scripts/listeners/`. A listener does three things:

1. It exports a `config` object that defines the event type and metadata.
2. It exports a `handler` function that filters and processes events.
3. It performs actions such as notify, archive and star through `ListenerContext` methods.

The system automatically loads enabled listeners and executes them when matching events occur. For the student, that means placing the file in that folder, setting `enabled: true` in `config`, and choosing an `event` such as `"email_received"`.